Resources as code means that the definition of a Claude API resource sits in version control next to your application. A teammate who wants to change a deployment's schedule or a memory store's description edits a file, and that edit is reviewed like any other code change. The approach extends to agents, environments, skills and vaults too, for six kinds in total. The tool that creates and updates the API's resources to match those files is `ant apply`, available in `ant` CLI 1.30.0 or later (1.34.0 or later for vault files).